**My agent forgets everything when a new session starts. Is there a built-in way to carry knowledge over in Claude Managed Agents?**

Yes, use a memory store. In Claude Managed Agents (beta), a memory store is persistent memory scoped to your workspace, and it survives across sessions. It holds individual text documents called memories, each up to 100KB.

Suppose an agent works on the same codebase every day and should keep notes on the project's conventions. You create a store with `POST /v1/memory_stores`, then attach it to each new session through the session's `resources[]` when you create that session. Because the store outlives any single session, notes saved on Monday are still there for a session that you start on Friday.